**Planning for a wait of up to 24 hours**

Up to 24 hours is the wait that an app has to tolerate when it submits Claude API requests as a group at the 50% lower price. In practice the majority of these groups are done inside an hour, but the app shouldn't depend on that. An app that can't hold out for Claude's replies should stay with standard requests; one that can is a good fit for a Message Batch.